Rosa's company routes Claude Code through an internal gateway set with `ANTHROPIC_BASE_URL`, and that gateway stops at 200K tokens. After an update, her long debugging sessions grow past what the gateway accepts.

The cause is a change in Claude Code 2.1.285 from September 29, 2026. Sessions behind a custom `ANTHROPIC_BASE_URL` were changed to use the 1M context window of models that have one: Opus 4.7 and later, Sonnet 5 and later, and Fable. The context window is the amount of conversation a model can take in at once.

Anyone whose gateway stops at 200K should run this in Claude Code:

```text
/autocompact 200k
```

Rosa runs it because of her gateway's ceiling. A colleague whose gateway has no 200K limit gets the 1M window on those models and doesn't need the command.